**Reference: reading the Didit MCP server's tool names**

The Didit plugin in the Claude marketplace gives Claude identity and fraud tools through an MCP (Model Context Protocol) server. Its listing names 24 tools. Every name starts with `didit_`, followed by a word for the area it belongs to and, in most cases, a word for the action.

Cases are the largest area under one prefix, with six tools: `didit_case_create`, `didit_case_get`, `didit_case_list`, `didit_case_manage`, `didit_case_search` and `didit_case_statistics`.

Compliance comes next with five:

```
didit_compliance_check_workflow
didit_compliance_generate_workflow
didit_compliance_interview_next
didit_compliance_profile_set
didit_compliance_requirements
```

Lists are spread over three prefixes. The blocklist group holds `didit_blocklist_add`, `didit_blocklist_get` and `didit_blocklist_remove`. The allowlist group holds only `didit_allowlist_add`. The plural prefix `didit_lists_` covers `didit_lists_create` and `didit_lists_delete`.

Two areas have a pair of tools each. For alerts these are `didit_alert_configure` and `didit_alert_list`, and for branding they are `didit_branding_get` and `didit_branding_update`.

Three tools stand alone: `didit_analytics`, which has no action word in its name, `didit_audit_log_list` and `didit_context_get`.

The groups add up as follows: six case tools, five compliance tools, six blocklist, allowlist and list tools, two alert tools, two branding tools and three single tools make 24.